The `x-api-key` and `anthropic-version` headers accompany a basic call to the Activity Feed of Anthropic's Compliance API. In this cURL example, the first holds a Compliance Access Key, the second is set to `2026-10-21`, and `limit=1` caps the response at one activity:

```bash
curl --fail-with-body -sS \
  "https://api.anthropic.com/v1/compliance/activities?limit=1" \
  -H "x-api-key: $ANTHROPIC_COMPLIANCE_ACCESS_KEY" \
  -H "anthropic-version: 2026-10-21"
```

Claude Platform on AWS and Claude Models on Google Cloud (Anthropic managed) differ: there, the platform's base URL and credentials take the place of a key.